Turning default subagent fan-out on for part of a session and off again later does not require touching the top-level `system` field of a Claude API request. Anthropic's orchestration mode example holds that field constant, which preserves the cached prefix, and announces each change of mode inside the conversation instead. The feature that makes this possible is the mid-conversation system message, and it requires a model and platform that support it.